A freelance engineer has three clients this quarter: a ticketing startup with a Claude Console organization, a shipping broker on Claude Enterprise, and a toy maker on Claude Platform on AWS. Each wants a spending report, and she needs to know what secret to ask each one for.

All three reports come from the Usage and Cost Analytics API (beta), and the credential follows the organization type. The ticketing startup, as a Console organization, supplies a Console Admin API key or another Admin API credential, such as an access token with the `org:admin` scope. The shipping broker, as an Enterprise organization, supplies a key with the `read:analytics` scope.

The toy maker is the exception. On Claude Platform on AWS, requests use that platform's own credentials instead. The same holds on Claude Models on Google Cloud (Anthropic managed).